A developer on a security-research tool that runs Claude through Amazon Bedrock has started building an internal checklist to decide which clients qualify for no-retention handling. A colleague then forwards a note from Anthropic saying that this company's customers apply to Anthropic directly.

The note changes the process. Ordinarily, a company that offers zero data retention (ZDR) to its end customers, meaning its own clients, checks their eligibility itself. When Anthropic has said that end customers apply directly, the company follows a separate process, letting end customers apply for zero data retention, instead.

On Amazon Bedrock, those end customers are eligible only after Anthropic approves them. The developer can drop the checklist. In its place, the company sends each end customer an enrollment link and checks for approval. ZDR on Amazon Bedrock is still set up for each AWS account that serves end customers.